**We're on the claude.ai Team plan. Can we call the Claude Code Analytics API?**

Not through your Team plan organization. The Claude Code Analytics API belongs to the Admin API, and organizations on the claude.ai Team plan don't have access to the Admin API.

Check whether your company also has a Claude Console organization. If it does, you can use the Admin API with that organization, authenticating with Admin API credentials such as a Console Admin API key and calling `/v1/organizations/usage_report/claude_code` on the Claude API. Keep in mind what the results include: the records cover only Claude Code usage that was authenticated against that Claude Console organization.